`website-generator`, shown as Website Generator, is a skill in the B12 plugin on the Claude marketplace. It uses AI to create a B12 website. The skill needs input before it can build anything: the user has to provide a brief description of their project or business. According to the B12 listing, the result is "a professional, engaging, and user-friendly website in seconds."